Getting a Claude Managed Agents session running from Go takes two steps once an environment exists. A session cannot start without an agent, so step one defines a reusable, versioned agent, and step two opens a session pointing at that agent and the environment. In the Anthropic Go SDK, step one is `client.Beta.Agents.New(ctx, anthropic.BetaAgentNewParams{...})` and step two is `client.Beta.Sessions.New(ctx, anthropic.BetaSessionNewParams{...})`, both under the `Beta` namespace. Test the returned `err` after each call before using the result.

```go
// Step two, given an agent returned by client.Beta.Agents.New
session, err := client.Beta.Sessions.New(ctx, anthropic.BetaSessionNewParams{
    Agent:         anthropic.BetaSessionNewParamsAgentUnion{OfString: anthropic.String(agent.ID)},
    EnvironmentID: environment.ID,
})
if err != nil {
    panic(err)
}
```